Marcus administers Claude for an insurance company. Last month he set the company's gateway at claude.ai under **Organization settings > Desktop 3P**, and now he wants instructions for configuring things centrally. A search leads him to the steps for Claude Code server-managed settings, the configuration that Owners on Claude for Teams or Claude for Enterprise plans deliver from Anthropic's servers through **Organization settings > Claude Code > Managed settings**.

Those steps are the wrong ones for his setup. An organization that sets its provider or gateway under **Organization settings > Desktop 3P** (https://claude.ai/admin-settings/desktop-deployment) follows the Enterprise Admin Console guide instead of the server-managed settings guide. The test is the same whether the value entered on that page is a provider or a gateway, so Marcus should open the Enterprise Admin Console guide and work from it.